Who is involved, and who should be engaged? Users can put those questions to the Endgame plugin for Claude about a buying committee, a deal team, an executive relationship, an account, an opportunity, a renewal or an implementation. The plugin handles them with a skill that creates a map of the stakeholders or brings one up to date, and that skill is named stakeholder-map.